A Slack link in a code comment, an internal hostname visible in a screenshot, or a codename inside a prompt would each keep an entry from passing review checks for the GitHub repository anthropics/claude-code-playground. The same holds for go-links, internal URLs and links to employee-only documents, whether they turn up in code, comments, prompts, screenshots or transcripts. Contributors confirm that none are present by working through the pre-flight checklist, `_template/PREFLIGHT.md`, before opening a pull request.